**Code review flagged my history builder. It filters each Claude response down to text blocks before appending. Why does that matter?**

The filter throws away thinking blocks, which carry Claude's earlier reasoning in an encrypted signature. Claude keeps that reasoning across turns when you add the whole response to `messages`. With the Python SDK and the Messages API:

```python
first = client.messages.create(
    model="claude-opus-5-6",
    max_tokens=16000,
    thinking={"type": "adaptive"},
    messages=messages,
)

messages.append({"role": "assistant", "content": first.content})
messages.append({"role": "user", "content": "What if the coupon is $30?"})
```

Send the thinking blocks back unchanged, including the ones with empty text. If your app uses tools, the filter is a bigger problem, because the blocks are required when you return tool results.